A newsletter-drafting service exits its Ruby loop whenever the agent goes quiet. Some runs end with no draft, because the agent was only waiting for permission to use a tool.

Idle has more than one meaning in Claude Managed Agents. On a `:"session.status_idle"` event, check `event.stop_reason.type`. The value `:requires_action` means the session is waiting on you, so the loop must keep streaming. For any other stop reason, break.

```ruby
stream = client.beta.sessions.events.stream_events(session.id)

stream.each do |event|
  case event.type
  in :"session.status_idle"
    break unless event.stop_reason.type == :requires_action
  else
    # handle tool-use and message events in their own branches
  end
end
```

The idle branch sends no answers itself. Each paused call is answered at that call's own event: when an `:"agent.tool_use"` or `:"agent.mcp_tool_use"` event has `evaluated_permission == :ask`, send a `user.tool_confirmation` for it with the Ruby SDK's `send_` method.